**My team is brand new to Claude Cowork and I'm not sure where to begin. Has anyone who uses it heavily given advice on the first step?**

Elli Rader, Chief Revenue Officer at Blank Metal, was asked in a Claude customer Q&A for the one thing to tell another team getting started with Cowork, the product that gives Claude access to local files and lets it complete tasks autonomously. Cowork is the primary tool at Blank Metal, an AI-native engineering firm. Rader's answer began, "Start with the Cowork training." The rest of the advice was to give teams the opportunity and support to build their own things. According to Rader, doing so unlocks "a ton of their creativity," which ultimately will drive better use cases.